Amara, a data engineer, installed `ripgrep` through her package manager after Claude Code stopped finding her pipeline files. Now she wants Claude Code to use that installed copy instead of the one it ships with, and she is wondering where to put the switch.

The switch is the variable `USE_BUILTIN_RIPGREP`, and the value that turns off the bundled binary is `0`. Claude Code accepts it in two places. She can set it in her shell environment, or she can add it to the `env` block of Claude Code's `settings.json` file:

```json
{
  "env": {
    "USE_BUILTIN_RIPGREP": "0"
  }
}
```

In the JSON form, the value is written as the string `"0"`. Either location makes Claude Code use the system `ripgrep`.